# Questions and answers on the Claude for Manufacturing onboarding skill

**Where does `onboarding` sit among the plugin's skills?**
In Anthropic's Claude for Manufacturing plugin, `onboarding` is outside every skill chain, yet every chain depends on it as a utility. Because it captures the plant's configuration, the other skills need not hard-code assumptions or repeat the same questions each run.

**How is it measured?**
By adoption and setup quality. No plant metric is attached to it.

**What does a plant receive from it?**
There are six outputs: a `## Plant context` memory block, a config profile page, a setup summary, a time configuration report, a connector options table and a gaps list. The gaps list sets out each missing item, which skills it affects and how each of them degrades.

**What is in the time configuration report?**
It gives the time zones declared for each data source and the rules for shift and day boundaries. It also gives the outcome of the offset self-check, a cross-check of a shared event for clock skew, and that outcome is included even when it is zero.

**Can setup proceed if the plant has no documents ready?**
Yes. The skill tells Claude to skip Step 2, the document drop, and to ask every later step directly.

**Which prevails when a document and the user disagree?**
The user does. Claude is to mention the contradiction once and name the file, which lets a stale document be found.

**Whose name goes on an approval?**
The skill has Claude ask for it and never take it from the account. That rule comes from `shared/replies.md`, along with two others: records handed to another skill are saved and summarised instead of pasted as raw YAML, and memory blocks are written where the plant's memory lives.